**Q: Our Claude eval has lots of cases, and running all of them every hill-climb round is pricey. Is there a principled way to spend less?**

Four levers lower the cost of the loop: fewer rounds, fewer reps (repeat runs per case), a cheaper judge model, or trimming to the discriminating cases. The last one fits your situation and works like this:

1. Rank the cases by cross-rep variance from the baseline run, meaning how much each case's result moved between reps.
2. Keep the top K and iterate on those.
3. At the end, run the full set on both the baseline and the winning configuration to confirm the result.

Make trimming an explicit, agreed choice. Otherwise the loop runs the same set every round.